Getting a first reply from Claude in Java takes a client, one parameters object and one call. With the Anthropic Java SDK it reads:

```java
import com.anthropic.client.AnthropicClient;
import com.anthropic.client.okhttp.AnthropicOkHttpClient;
import com.anthropic.models.messages.Message;
import com.anthropic.models.messages.MessageCreateParams;
import com.anthropic.models.messages.Model;

AnthropicClient client = AnthropicOkHttpClient.fromEnv();

MessageCreateParams params = MessageCreateParams.builder()
    .maxTokens(1024L)
    .addUserMessage("Hello, Claude")
    .model(Model.CLAUDE_OPUS_5_6)
    .build();

Message message = client.messages().create(params);
```

The builder receives the token limit as a long, the user's words as a string, and the model as a constant. The response arrives as a `Message`, returned by `client.messages().create(params)`.